The **Rate limits** page in the Claude Console, at `platform.claude.com/spending/rate-limits`, shows the rate limits of an organization on Claude Models on Google Cloud (Anthropic managed). Its badge reads **Custom tier** for every organization on this offering, no matter which usage tier the organization is actually in. For programmatic access to the same limits, use the Rate Limits API.